**A coworker without admin scope ran `terraform apply`, and it errored at our `anthropic_federation_issuer`. It's still in state. Is the state stale now?**

The error gives no reason to think so. On the Claude API, a login or federation profile that lacks the `org:admin` scope can't see service account or federation resources. When a plan, apply or destroy with the Anthropic Terraform provider (beta) reaches one of them, it stops with an error and keeps the resource in state.

That error reflects what the credential can see and doesn't mean the issuer was deleted. Don't run `terraform state rm` to make it go away. Give the provider block that manages the issuer a credential with `org:admin` and plan again to see the real situation.